**I assume the iMessage plugin for Claude Code routes my texts through some relay server and needs a bot token. Where do I get one?**

There is no token to get. According to its listing in the Claude plugin marketplace, the iMessage plugin uses "no external servers, no tokens" and is "fully local". For incoming messages, it reads chat.db, the local database file on your Mac, directly. For outgoing replies, it sends through AppleScript. What you supply instead is a macOS permission: after installing the plugin, you grant your terminal Full Disk Access in System Settings and then run `/imessage:configure`.